**Does JSON key order break the fallback credit match on the Claude API?**

*My retry is rejected for not matching the refused request. My serializer reorders keys and pretty-prints, so I'm sure that's the culprit. Should I replay the raw bytes?*

Your serializer isn't the cause: key order and whitespace don't matter for the match. In the fallback credit beta, the retry that carries the token has to match the refused request to get the cache credit, so look for a difference in content. Log both request bodies and both `anthropic-beta` headers, then compare them. Include the headers because a beta sent on only one of the two requests can fail the match with the same message as a body difference. Check too that your code didn't remove thinking blocks.